**TypeScript + Claude on Amazon Bedrock: which package, and what's the minimal call?**

The package is `@anthropic-ai/bedrock-sdk`, and its default export is the `AnthropicBedrock` client. Here is a request to Claude Opus 4.6 on `bedrock-runtime`:

```typescript
import AnthropicBedrock from "@anthropic-ai/bedrock-sdk";

const client = new AnthropicBedrock({
  awsAccessKey: "<access key>",
  awsSecretKey: "<secret key>",
  awsSessionToken: "<session_token>",
  awsRegion: "us-west-2"
});

const message = await client.messages.create({
  model: "global.anthropic.claude-opus-4-6-v1",
  max_tokens: 256,
  messages: [{ role: "user", content: "Hello, world" }]
});
console.log(message);
```

For models numbered 4.6 or lower, install with `npm install @anthropic-ai/bedrock-sdk@0`. That gets the last major version before API version `2026-10-21`, which those models don't support on Bedrock. `awsSessionToken` is for temporary AWS credentials.